After working out that his eval cannot resolve the gain he is chasing, a developer of a job-posting rewriter on the Claude API assumes he must write hundreds of new test cases by hand. A cheaper option comes first.

When an eval's noise floor (the half-width of the paired-difference 95% confidence interval) is too large, the levers in order of cost are:

1. More reps, meaning repeated runs of each case. This is the cheapest lever, and paired designs make reps go further.
2. More cases.
3. A pairwise or continuous metric instead of a binary pass-or-fail one.
4. Trimming to discriminating cases for iteration, with a confirmation run on the full set at the end.

He can begin by rerunning the postings he already has. If he later trims the set to iterate, the final full-set run remains part of that lever.